**How do I enable Enterprise Frontier Safeguards on one workspace? Claude Platform on AWS.**

Everything happens on the Data retention page of the Claude Console (https://platform.claude.com/data-controls/retention). For Enterprise Frontier Safeguards (EFS), a beta feature, work through it like this:

1. At the top of the page, change the selection from **Organization** to the workspace you created for EFS.
2. Select the **Enterprise Frontier Safeguards** card.
3. Select your storage bucket.
4. Pick your own encryption key, if you want to use one.
5. Save.

Stay on the page throughout and hold off on saving between steps: there is a single save, at the end. Organizations with a Legacy Zero Data Retention (ZDR) arrangement differ at the start, because they select the card while creating a new workspace.